A solo general counsel has read the results of a bulk clause review and asks what to do next. The ai-tool-handoff skill in Anthropic's corporate-legal plugin (claude-for-legal repository) tells Claude to close with a next-steps decision tree, a set of options defined in the `## Outputs` section of CLAUDE.md. There are five default branches: draft the X, escalate, get more facts, watch and wait, and something else. The skill calls these "a starting point, not a lock-in" and instructs Claude to customize the options to what the skill just produced, here the checked Luminance or Kira results. The decision itself stays with counsel. The skill puts it this way: "The tree is the output; the lawyer picks." The general counsel receives tailored options and selects one.